# Running old and new models together: rules for a gradual traffic shift

Suppose a router divides Messages API traffic between Claude Fable 5 and Claude Fable 5.2, or between Claude Mythos 5 and Claude Mythos 5.2, while confidence builds. Five rules govern that period.

**Size the new lane on its own.** The rate limit for `claude-fable-5-2` is distinct from the one that Claude Fable 5.1 and Claude Fable 5 share, so look it up before production traffic arrives. A Priority Tier commitment serves Claude Fable 5 but not Claude Fable 5.2, which needs separate capacity planning.

**Configure advisors per lane.** If the beta advisor tool is in use, change the advisor's `model` whenever the executor (the model being advised) changes. Executors on Claude Fable 5.2 or Claude Mythos 5.2 accept `claude-fable-5-2` or `claude-mythos-5-2`. An advisor left on Claude Fable 5 or Claude Opus 5.5 causes a 400 error with a Claude Fable 5.2 executor.

**Promoting a conversation keeps its reasoning.** Claude Mythos 5.2 reads Claude Mythos 5's `thinking` blocks, just as Claude Fable 5.2 reads Claude Fable 5's.

**Demoting one loses the newer reasoning.** After a router or fallback sends a Claude Fable 5.2 conversation to Claude Fable 5, the older model works without Claude Fable 5.2's blocks. Claude Mythos 5 likewise can't read Claude Mythos 5.2's blocks. The API drops them and the request still succeeds.

**Don't filter blocks yourself, and watch the account.** Pass each `thinking` block back unchanged on every turn, empty ones included. When a stored Claude Fable 5.2 conversation is replayed, use the account that produced it or a linked account, because blocks from another account are dropped.